**Do I have to paste the client setup and message loop every time I want to ask the observability agent something?**

No. The Claude Cookbook notebook "The observability agent" (September 12, 2025) comes with a module, `observability_agent/agent.py`, that wraps the pattern into a reusable function named `send_query`. The pattern is a Python Claude Agent SDK agent connected to the GitHub MCP (Model Context Protocol) server to check things such as CI status. The function is async, so you await it:

```python
from observability_agent.agent import send_query

result = await send_query(
    "Check the CI status for the last 2 runs in anthropics/claude-agent-sdk-python. Just do 3 tool calls, be efficient."
)
```

The import comes from the cookbook's own module rather than from `claude_agent_sdk`. Activity display, context reset and result visualization are handled inside it.